**Where Skills Come From on Each Claude Surface**

Skills, which teach Claude repeatable workflows, are available on three Anthropic surfaces. Each one has its own route for getting started, as Anthropic described on December 18, 2025.

| Surface | How skills are obtained or used |
|---|---|
| Claude apps | Browse the skills directory, then enable in Settings > Capabilities > Skills |
| Claude Code | Install from the plugin directory, or check skills into your repository |
| Claude Developer Platform (API) | Use skills through the `/v1/skills` endpoint |

The three paths differ in where the skill lives from the user's point of view. In the Claude apps, a person turns it on through a settings menu. In Claude Code, a developer has two choices: install from the plugin directory, or commit the skill into the repository. On the Claude Developer Platform, access goes through the API, at `/v1/skills`. Anthropic also notes that skills require Code Execution and File Creation to be enabled.

Beyond Anthropic's own products, the same announcement published Agent Skills as an open standard. Anthropic's stated belief is that skills, like MCP, ought to be portable across tools and platforms, meaning that a given skill should function on Claude and on other AI platforms alike. The company reported that it had been working on this with members of the ecosystem.